# Design note: how command execution settings fit together in Claude for Government

Claude for Government treats whether Claude can run commands, where it runs them, and whether it asks first as separate settings. All of them are under Integrations on the admin portal's **Config** page.

**The parent switch.** **Shell commands** lets Claude run shell commands during tasks in Claude Desktop and Claude Code. It is on by default. Two features depend on it and turn off with it: **Advanced file analysis in Chat**, which runs code in a sandbox for data analysis, and **Terminal panel tools**.

**The terminal panel.** **Terminal panel tools**, on by default, lets Claude run commands in the Terminal panel of Claude Desktop's Code tab. Those commands run as the user, outside of Claude's sandbox. One platform limit applies on macOS and Linux with Claude Desktop 4.23118.0 or later: wherever **Allowed network hosts** or **Allowed workspace folders** restricts access, Claude can only read the panel in local sessions.

**The prompt.** **Require approval for each command** applies to Claude Desktop and Claude Code. In Claude Desktop it asks the member before Claude uses its shell tool. The default is off, so commands can run without asking until an administrator changes it.

**The mode that skips prompts.** **Bypass-permissions mode** decides whether members can use the mode that skips permission prompts, and it is **Blocked** by default. That mode is called bypass-permissions mode in Claude Code and **Skip all permissions** in Claude for Microsoft 365. The setting applies to Claude Code where the agency has the **Claude Code** section, to Claude Desktop 1.46388.1 or later, and to Claude for Microsoft 365 where the agency has the **Microsoft 365 features** card.